"AI Fluency for pK–12 educators" and "AI Fluency for pK-12 Train the Trainer" are two courses in Claude Academy's Claude for K-12 collection, and both rest on the 4D Framework. They differ in whom they serve. The first fits an educator who is developing their own AI fluency. The second fits an educator who intends to lead AI fluency training for colleagues.